**Q: I have five minutes to brief my team on the Claude Files API. How would you group its capabilities?**

Four groups cover it:

1. **Upload.** A file goes to Anthropic's secure storage, and you receive a unique `file_id`.
2. **Download.** This applies only to files created by skills or by the code execution tool. Files you uploaded yourself can't be downloaded.
3. **Reference.** A Messages API request names the `file_id`, so the content isn't uploaded again.
4. **Manage.** List, retrieve and delete operations let you see and clean up what's stored.

Spend extra time on the second group, because its limit affects design: anyone who needs an original document later has to keep a copy outside the Files API.